**Q: What does a UI state file have to export in the email-agent demo? A concrete example would help.**

The UI State and Components Specification (email-agent demo, anthropics/claude-agent-sdk-demos) has each TypeScript UI state file import `UIStateTemplate` from `'../types'`, define an interface for the state, and export a `config`. That `config` has `id`, `name`, `description` and `initialState`, which is the state used when it is created.

```typescript
import { UIStateTemplate } from '../types';

interface FinancialDashboardState {
  expenses: Array<{
    id: string;
    amount: number;
    category: string;
    date: string;
    description: string;
    source: string;
  }>;
  income: Array<{
    id: string;
    amount: number;
    source: string;
    date: string;
  }>;
  categories: Record<string, {
    total: number;
    count: number;
  }>;
  monthlyTotals: Record<string, {
    expenses: number;
    income: number;
    net: number;
  }>;
}

export const config: UIStateTemplate<FinancialDashboardState> = {
  id: "financial_dashboard",
  name: "Financial Dashboard",
  description: "Tracks income, expenses, and financial metrics",
  initialState: {
    expenses: [],
    income: [],
    categories: {},
    monthlyTotals: {}
  }
};
```

The interface is passed as the generic argument to `UIStateTemplate`.